Luis wants his inventory browser for a bike shop to appear beside the chat in Claude. He guesses at a name for that placement, adds it to his configuration, and now nothing renders.

His MCP App's view, one rendered instance of the app's UI in Claude, was given this second argument to the `App` constructor:

```ts
{ availableDisplayModes: ["inline", "sidebar"] }
```

The MCP Apps SDK doesn't define `sidebar`, and when `availableDisplayModes` contains a value that the SDK doesn't define, the view doesn't start. Claude uses the mode `fullscreen` for a view in the side panel as well as for one that is full screen, so the working TypeScript is:

```ts
{ availableDisplayModes: ["inline", "fullscreen"] }
```

The side panel isn't available in every organization or conversation, so Luis should also check that his organization has it.